**Tool confirmations: three things they leave open**

A tool confirmation in a Claude Managed Agents session with async tools covers the input of one call. It leaves three matters open. First, other calls can alter files, the shell's working directory and the shell's variables while the call waits. Second, the agent can get to the same goal by another route before you answer. Third, order is not preserved, since a call you allow can start while an earlier call is still waiting.